**Same prompt, different headings**

"HIGH PRIORITY IMPACTS" headed the Customers and Suppliers analyses, which also had medium priority headings, while Employees and Investors were organized under "Priority 1/2/3". Long-term timelines began at 12+ months for Customers, 6+ months for Employees and 18+ months for Investors. All four calls received one prompt, which said only "Format with clear sections and priorities." about layout. This variation appeared in the recorded sample output of the parallelization workflow, concurrent LLM calls on independent inputs, in the Claude Cookbook's non-production notebook "Basic workflows", published December 19, 2024.